After finishing the statistics chapter, a medical writer cannot decide where to describe how the trial is overseen and which ethical rules apply to it. He also worries about repeating the ethical principles twice.

In the NIH/FDA clinical protocol template from the clinical-trial-protocol skill in Anthropic's anthropics/healthcare GitHub repository, the answer is Section 10, Supporting Documentation and Operational Considerations. Its subsection 10.1, Regulatory, Ethical, and Study Oversight Considerations, covers the regulatory and ethical considerations and the context for conducting the trial. The guiding ethical principles themselves are included in the Statement of Compliance at the beginning of the protocol. Both the Section 10 and 10.1 headings say "No text is to be entered in this section," so he writes his content under the lower subheadings, beginning with those of 10.1.1, Informed Consent Process.